**Making the first tokens count**

If the part of a Claude response that a user needs sits at the end, the early tokens carry nothing to act on, and the useful content is the last to be written. Moving that part to the front changes which tokens the model generates first. On the Claude API this is a design choice in the output shape, the response format described in the prompt: lead with what the user acts on.